A newly hired in-house lawyer is handed a three-year software subscription agreement and wonders what to look for beyond liability and indemnity. The saas-msa-review skill, part of the commercial-legal plugin in Anthropic's claude-for-legal repository, adds an overlay of six subscription-specific categories: auto-renewal mechanics, price escalation, data portability and exit, uptime and SLA, subprocessors, and service changes and deprecation.

For each category, the skill tells Claude to list what the contract says and compare it with the team's recorded position in `~/.claude/plugins/config/claude-for-legal/commercial-legal/CLAUDE.md`. Claude is told not to apply hardcoded thresholds, because the right numbers vary by deal size, vendor leverage and the team's risk tolerance. The lawyer runs `/commercial-legal:review`, which loads the skill when it detects a SaaS or subscription agreement, and gets a draft for attorney review.